**`bedrock-mantle` serves a Messages API and so does Claude Platform on AWS. Same thing under two names?**

No. They differ in who operates the stack and who processes the data. Claude in Amazon Bedrock (`bedrock-mantle`) is Claude operated by AWS, with the Messages API at `/anthropic/v1/messages`. It is the option for cases where AWS has to be the sole data processor.

Claude Platform on AWS is operated by Anthropic and exposes the Claude API at `/v1/{endpoint}`. There, Anthropic is the data processor for inference inputs and outputs, while AWS processes billing and identity metadata. Zero Data Retention on Claude Platform on AWS is opt-in, requested through your Anthropic account representative, and might not apply to every model. The data retention requirement for Covered Models applies on both platforms.